`_id()` is an example of the underscore-prefixed methods on Anthropic Java SDK response objects. Each of these methods gives access to the raw JSON value of a response property, returned as a `JsonField` from `com.anthropic.core.JsonField`. For the `id` property of a Claude API Messages response, the return type is `JsonField<String>`. In this snippet, `client` is the SDK client and `params` is a `MessageCreateParams`:

```java
import com.anthropic.core.JsonField;

JsonField<String> id = client.messages().create(params)._id();
```